**Decision guide: archive, delete or detach in Claude Managed Agents (Ruby SDK)**

Cleanup in Managed Agents can target an environment, a session, or a resource, which is an item such as a file attached to a session. The right call depends on what should go away and what should keep running.

**Look first.** `client.beta.environments.list` returns your environments, and `client.beta.environments.retrieve(environment.id)` fetches a single one by ID.

**Freeze an environment while sessions still use it: archive.** An archived environment becomes read-only, and the sessions that already exist continue.

```ruby
client.beta.environments.archive(environment.id)
```

**Remove an environment that nothing uses: delete.** Deletion is possible only when no sessions reference the environment. If some still do, archiving is the option that leaves them working.

```ruby
client.beta.environments.delete(environment.id)
```

**Remove one session: delete the session.**

```ruby
client.beta.sessions.delete(session.id)
```

**Take one attachment off a session and keep the session: detach the resource.** This call needs two IDs. The resource's ID comes first, positionally, and the session's ID follows as the `session_id:` keyword.

```ruby
client.beta.sessions.resources.delete(resource.id, session_id: session.id)
```

| Goal | Method | Condition or effect |
|---|---|---|
| Make an environment read-only | `environments.archive` | Existing sessions continue |
| Remove an environment | `environments.delete` | No sessions may reference it |
| Remove a session | `sessions.delete` | Takes the session ID |
| Detach a resource | `sessions.resources.delete` | Takes resource ID and `session_id:` |

Every method in the table is reached through `client.beta`.